**Recovering a helper whose name stopped working**

After restarting Claude Code and resuming his session, Andre, an embedded systems engineer, asks Claude to message his `driver-review` helper. Claude can't reach it by that name, and he is about to redo the review.

The helper is a subagent, an assistant with its own context window, and Andre can give Claude its agent ID instead. To find the ID, he looks for the name in the `agent-{agentId}.meta.json` files, filling in his project and session ID:

```bash
grep -l "driver-review" ~/.claude/projects/{project}/{sessionId}/subagents/agent-*.meta.json
```

The matching file name contains the ID. After one message by ID, the name works again, unless a newer agent has taken it. This procedure isn't for a subagent that launched as an agent team teammate, since the agent team limitations apply there.